# Design note: tools and permissions in two Claude Code GitHub Action workflows

Two settings shape what a Claude Code GitHub Action job can do. The `permissions` block sets the job's GitHub access, and it should grant nothing beyond what the job needs. The `claude_args` input hands CLI arguments to Claude Code, including `--model` for model selection and `--allowedTools` for tool access.

## Pull request review

This job fires on `pull_request` with `types: [opened, synchronize, ready_for_review, reopened]`.

```yaml
permissions:
  contents: read
  pull-requests: read
  issues: read
  id-token: write
steps:
  - uses: actions/checkout@v6
    with:
      fetch-depth: 1
  - uses: anthropics/claude-code-action@v1
    with:
      anthropic_api_key: ${{ secrets.ANTHROPIC_API_KEY }}
      plugin_marketplaces: "https://github.com/anthropics/claude-plugins-official.git"
      plugins: "code-review@claude-plugins-official"
      prompt: "/code-review:code-review --comment ${{ github.repository }}/pull/${{ github.event.pull_request.number }}"
      claude_args: '--allowedTools "mcp__github_inline_comment__create_inline_comment"'
```

Here `claude_args` allows one tool, the one that posts inline comments.

## Daily report

The second job fires on `schedule` with `cron: "0 9 * * *"`, which is 09:00 UTC daily.

```yaml
permissions:
  contents: read
  issues: read
  id-token: write
steps:
  - uses: anthropics/claude-code-action@v1
    with:
      anthropic_api_key: ${{ secrets.ANTHROPIC_API_KEY }}
      prompt: "Generate a summary of yesterday's commits and open issues in ${{ github.repository }}"
      claude_args: |
        --model claude-opus-5-5
        --allowedTools "mcp__github__list_commits,mcp__github__list_issues"
```

## What differs

The report job has no `pull-requests` permission and no checkout. Its two GitHub MCP tools read commits and issues through the GitHub API, which makes the checkout optional. It also selects `claude-opus-5-5` explicitly, while the review job leaves `--model` out. Both jobs include `id-token: write`, which the action's default GitHub App authentication requires. For any workflow in which Claude edits code, review its changes before merging them.